**Reading a model entry line by line**

A self-hosted Claude Managed Agents server has a built-in model catalog, and each entry under `models.settings` either changes a catalog model or adds a new one. An entry for a catalog model can be short, since any field that it omits keeps the built-in value. The entry below adds a model called `acme-planner`:

```yaml
models:
  settings:
    acme-planner:
      fast_supported: false
      inference_geo_supported: false
      forced_tool_choice_supported: false
      effort_supported: true
      effort_levels: [low, medium, high]
      effort_default: medium
      thinking: enabled
      thinking_budget: 8000
```

- `fast_supported: false` declares that the model doesn't accept `speed: "fast"`.
- `inference_geo_supported: false` declares that the model doesn't accept `inference_geo`.
- `forced_tool_choice_supported: false` keeps the server from ever forcing a tool on this model. The only forced-tool requests that the server makes are for running a `web_search` or `web_fetch` call.
- `effort_supported: true` says that the model accepts an effort level. On a model with no built-in levels, this makes `effort_levels` required, and on a model with no built-in default, it makes `effort_default` required.
- `effort_levels` draws from five names: `low`, `medium`, `high`, `xhigh` and `max`. This entry lists three of them.
- `effort_default: medium` is the level for a session whose agent names none. A value of `max` would be wrong here, because the default must be one of the listed levels.
- `thinking: enabled` selects the thinking mode that the server requests. The alternative is `adaptive`.
- `thinking_budget: 8000` is the number of tokens that the server sends as the thinking budget with `thinking: enabled`.